# Troubleshooting: errors from the Compliance API's Security posture endpoint

Security posture is a Compliance API endpoint with a lower rate limit of its own, keyed to the parent organization. It also draws on the shared limit of 600 requests per minute that all `/v1/compliance/*` endpoints use for each parent organization.

**Symptom: a 429 arrives although total traffic is under 600 requests per minute.**
The endpoint's own limit may have refused the request. Each request admitted by the shared limit is also counted against the endpoint's limit, so the refused call still cost one shared request. Wait the number of seconds in `retry-after` before trying again.

**Symptom: the `anthropic-ratelimit-requests-*` headers show different numbers than other Compliance API endpoints do.**
This is expected. On Security posture, the headers describe the limit that refused the request. When neither refused it, they describe whichever of the two limits has fewer requests left.

**Symptom: quota drops while calls return 404.**
A 404 is charged to both limits in three situations:

* Security posture isn't available to the requested organization.
* The Security posture page has been turned off for that organization.
* The endpoint doesn't serve that organization.

**Symptom: a 403 for a missing scope leaves the quota unchanged.**
Scope is checked before the rate limit on this endpoint, so that 403 uses nothing. Elsewhere in the Compliance API, the same mistake costs one quota unit. Create a key that carries the missing scope.

**Symptom: a 503 keeps returning for one organization.**
Most Compliance API 503 responses are transient and are retried with exponential backoff. A Security posture 503 is an exception to that rule, because it can keep recurring for a single organization. Include the `request-id` response header value when escalating to support.